An app rebuilt with AI can be technically correct and still experientially flat. Finding those spots, along with the places where AI got things right, is the critique that learners perform on their rebuilt clinic app in Claude Academy's "AI Fluency for Builders" course. They then do a short accessibility audit and write down whatever AI overlooked. Both steps close out the exercise named The Clinic Wait Time Project, Part 3, in the lesson "Discernment for user experience".